A designer wants several screens of the same app to appear in a plan, styled alike and sized to fit whatever column the reader has, without repeating the CSS for each one.

The html-plan plugin's `doc-mock` element shows real HTML, written in a `<template>`, inside a frame chosen with `frame="none|browser|phone|desktop|terminal"`. The attribute `w` is the width she designs at: the mock renders at that width in a shadow root and scales down to the column. `h` clips the height, `url` and `title` fill the frame's chrome, `label` sits above and `caption` sits below.

```html
<doc-mock frame="none" w="440"><template>
<div class="ui">
  <div class="ft"><span class="btn pri">Send</span></div>
</div></template>
</doc-mock>
```

To share styles across mocks of one app, she writes one page-level `<style data-mock-shared>…</style>`. A single mock can also use inline styles or a `<style>` in its template.